A report built from the Activity Feed can state that a Claude Tag domain entry went from two path patterns to four, but it can't say what those patterns are. Rule events never include the wording of a path pattern or a path prefix. What `ccr_agent_proxy_rule_created` and `ccr_agent_proxy_rule_updated` do provide is a number, in the field `path_pattern_count`. Reading the domain entry fills in the current patterns. The Claude Tag API, a beta, isn't available outside Claude Enterprise organizations.